**HTTP 409 when updating a memory**

An HTTP 409 status is what the Claude API's beta Update a Memory endpoint (`POST /v1/memory_stores/{memory_store_id}/memories/{memory_id}`) returns when a condition attached to the request fails. Attaching such a condition makes the update apply only if the memory in the memory store meets it. An update sent with no condition goes through unconditionally. The optional body parameter that holds the condition is `precondition`.